After acquiring two smaller studios, an animation group has several Claude organizations under a parent organization. A developer creates a new Admin API key in the Claude Console for a reporting script and finds that it reaches just one of them.

This matches the rules from December 8, 2026, when Centralized Management went out of beta. New Admin API keys from claude.ai and the Claude Console cover one organization. A key that works across all of the parent's organizations is created at admin.claude.com, under two conditions: the parent organization is enrolled in Centralized Management, and it includes a Claude Enterprise organization.

Once the group meets both conditions, the developer can create the script's key at admin.claude.com. Older scripts need no urgent rework, since existing keys keep their access.